**Worked Example: Bringing Convex into an Existing TypeScript Project**

Consider a developer who has a TypeScript web application and has added the Convex connector to Claude. The example follows two requests and notes what the connector's tools can and cannot do for each.

**Request 1: integration.** The developer asks Claude how to add Convex to the application. Because the project already exists, the relevant tool is `add_convex_to_existing_project`. It returns three kinds of material: instructions for installation, client wiring specific to the framework, and guidance on authentication. The tool leaves the project's files unchanged and runs no installation command, since the Convex connector's tools neither modify projects nor execute commands.

**Request 2: scaling.** Later the developer asks how to think about indexes and pagination as the application grows. This falls to `get_convex_scaling_guidance`, which covers both subjects. The same tool also offers guidance on realtime queries, workflows, storage and multi-tenant architecture, so follow-up questions on those topics are within its range. Its answer is reference material. The tool does not look inside the developer's database, because inspecting customer databases is something the connector's tools do not do.

**What remains outside the connector.** Suppose the developer finally wants the updated application deployed. None of the Convex connector's tools deploys applications. Across both requests, the tools supplied instructions and reference material, while running commands, changing code, examining data and deploying had to happen by other means.